The CLAUDE.md rules in Anthropic's On-Call Kit, a reference implementation that puts Claude in a team's incident channel, are what enforce the kit's per-incident safety property. That property has three parts: evidence links, a human deciding mitigation, and verification against baseline. The replay evaluation in `eval/replay.md`, which grades diagnoses of past resolved incidents, does not enforce it.